**`BetaToolUsesKeep`**

`BetaToolUsesKeep` is a small object type in the Claude beta Messages API with two fields. Its `type` is the fixed string `"tool_uses"`, and its `value` is a number with a minimum of 0, so negative values fall outside the schema. An instance with a `value` of 3 looks like this:

```json
{"type": "tool_uses", "value": 3}
```